**Q: If I tell Claude "focus on SaaS, 10–100 employees" during lead triage, I assume it keeps that as my target customer from now on?**

It doesn't carry over. The lead-triage skill in Anthropic's Small Business plugin treats that statement as a custom ideal customer profile (ICP), the description of a target company that HubSpot leads are scored against for company fit. The skill tells Claude to apply an ICP stated at runtime for that session only. During the session, "focus on SaaS, 10–100 employees" overrides the default profile, which is any industry with 1–50 employees. An owner who wants the same focus in a later session needs to state it again.